**A user message arrives during a long test run**

A user types a question while a 4-minute test run is still going. Your application may be sitting on an unanswered `wait` call from Claude, or it may be idle because Claude ended its turn before the result came. Either way, it should quit waiting as soon as the message comes in. Covering only one of the two cases is incomplete. This rule applies to any loop for async tools on the Claude Messages API that takes user messages after the first.